An Actor in the Claude Enterprise Admin API identifies who submitted or resolved a spend limit increase request, and its `type` is `user_actor` or `scoped_api_key_actor`. A `user_actor` carries `user_id`, the same value that the `actor_ids[]` filter accepts. It also has `name`, which is `null` if the account is deleted or no name is set, and `email_address`, which is `null` for a deleted account. A `scoped_api_key_actor` carries `scoped_api_key_id`, prefixed `apikey_`. That key may since have been deleted or revoked, so lookups can fail. The API is in public beta for Enterprise plans with usage credits enabled.